**Q: Okay, Claude for Google Workspace is installed, and I'm staring at my document with no idea where it went. How do I actually start it?**

Look under Extensions. Once Claude for Google Workspace is installed, the steps are:

1. Open a file.
2. Choose Extensions.
3. Choose Claude.
4. Choose Open Claude.

The add-on, which is in beta, covers Google Docs, Google Sheets and Google Slides, so the file you begin from would be a document, spreadsheet or deck. Since your document is already open, you can go straight to Extensions, then Claude, then Open Claude.